`insert` places new text relative to an existing line in the Claude API memory tool, whose commands your application executes. The content of `insert_text` goes after the line numbered `insert_line`. This input adds an item below line 2:

```json
{
  "command": "insert",
  "path": "/memories/checklist.txt",
  "insert_line": 2,
  "insert_text": "- Update the changelog\n"
}
```

A value of `0` targets the beginning of the file. Numbers outside `[0, {n_lines}]`, where `{n_lines}` is the file's line count, should produce:

```text
Error: Invalid `insert_line` parameter: {insert_line}. It should be within the range of lines of the file: [0, {n_lines}]
```